**How careful do I really need to be when adding Agent Skills to a Claude agent that can change live orders in our store?**

Apply the same caution you would to installing software on that system. An Agent Skill packages instructions and, optionally, code that extend what Claude can do, so its origin matters. Use Skills only from trusted sources, which means two categories: Skills you created yourself and Skills you obtained from Anthropic.

An agent that modifies live orders falls into the case that calls for particular care, namely a production system with access to sensitive data or critical operations. If you must use a Skill from an untrusted or unknown source, exercise extreme caution and audit it thoroughly before it runs.